**Reference card: four events for steering a Claude Managed Agents session**

All four payloads go in the `events` list of `client.beta.sessions.events.send(session.id, events=[...])` in the Python SDK. Claude Managed Agents is a beta feature.

**Continue an earlier session: `user.message`**

```python
{"type": "user.message", "content": [{"type": "text", "text": "Now run the tests against the changes you made earlier."}]}
```

A session persists after an interaction ends. To resume it, pass the session ID you saved and send a message as usual. Nothing else has to be called first.

**Redirect work in progress: `user.interrupt`, then `user.message`**

```python
events=[
    {"type": "user.interrupt"},
    {"type": "user.message", "content": [{"type": "text", "text": "Instead, focus on fixing the bug in line 42."}]},
]
```

The first event stops the agent. After the interrupted turn ends, the second becomes the start of the next turn.

**Approve or reject a waiting call: `user.tool_confirmation`**

```python
{"type": "user.tool_confirmation", "tool_use_id": event.id, "result": "deny"}
```

`tool_use_id` carries the ID of the tool call event, and `result` is either `"allow"` or `"deny"`. Other SDKs name the fields differently:

| SDK | ID field | Result field |
| --- | --- | --- |
| Java | `toolUseId` | `result` |
| PHP | `toolUseID` | `result` |
| C#, Go | `ToolUseID` | `Result` |

**Finish a custom tool call: `user.custom_tool_result`**

```python
{"type": "user.custom_tool_result", "custom_tool_use_id": event.id, "content": [{"type": "text", "text": "42 rows updated"}]}
```

A custom tool is one that runs in your own system. When its `agent.custom_tool_use` event has `evaluated_permission` set to `ask` (`evaluatedPermission` in Java and PHP, `EvaluatedPermission` in C# and Go), approve it with the same `user.tool_confirmation` shown above. Approval alone leaves the call unfinished, so your client must then run the tool and send this result event.